**Q: We haven't settled how our new device is classified or which regulatory route it takes. Do I need to figure that out before using Claude's clinical trial protocol skill?**

Working that out is one of the jobs the skill does. The Clinical Trial Protocol Draft Generation demo skill for Claude searches for relevant FDA guidances and uses them to determine the classification and the regulatory pathway of your medical device or investigational drug. This is part of how it turns your initial documentation into an initial phase 2 or phase 3 protocol draft. Because it is a sample skill, review it thoroughly and adjust it to your workflow before uploading it to Claude.